A spreadsheet of email addresses is how a recipe-app company tracks who may manage security sign-offs. The developer is about to load it into the alerting tool and compare it with the address on each Claude activity record.

That key is fragile. On a Compliance API Activity Feed activity, `actor.email_address` is the address that the person had when the activity was recorded, so it can disagree with the spreadsheet once an address changes. Claude Platform's sample Security posture allowlist rule keys on `actor.user_id`. The developer replaces the addresses with each manager's `user_id`, stores them in the security information and event management (SIEM) system as `allowed_user_ids`, and matches like this:

```sql
type == "org_security_control_attestation_updated"
AND actor.type != "system_actor"
AND NOT (actor.type == "user_actor" AND actor.user_id IN allowed_user_ids)
```

The name `allowed_user_ids` is the company's own list, not a feed field.